**Anthropic Ruby SDK 2.20.0: Project reporting and telemetry health**

Anthropic Ruby SDK 2.20.0, dated 2026-12-10, shipped four API features. The usage and cost reports gained filtering and grouping by claude.ai Project. Those same reports also gained filtering and grouping by Project tag. The Admin API gained support for Project tags. Finally, telemetry destinations, which were in beta in that version, gained the `delivery_health.traces` field.